**Which kinds of output are cheap to make**

For next year's plan, a financial analyst at a media agency wants to know whether producing code with Claude costs more per sitting than producing a content draft. Total spend doesn't help her, because some kinds of work simply happen more often.

A smart report on Claude Enterprise has a section built for this, called "Cost per session by type of output". It shows the average spend per session for each kind of output, so readers can see what is cheap or expensive to produce. Because the figure is an average per session, she can compare output types regardless of how many sessions each has. Smart reports state costs at list price and cover a time range of up to the last 28 days. The feature is off by default and is turned on in the organization's settings.